Every Friday, Marcus's agent builds a warehouse stock summary, and his pickup script looks for it in one particular sandbox folder. He wants a tidy way to tell the agent where final files belong.

With Claude Managed Agents on Amazon Bedrock, he marks that folder in the beta Create Session request (`POST /anthropic/v1/sessions`). A `sandbox_path` resource refers to a folder or file the sandbox already holds, and setting its `is_output` field to true tells the model to put finished work there.

```json
{
  "type": "sandbox_path",
  "path": "/srv/reports/final",
  "is_output": true
}
```

The flag defaults to false, and sending null selects false too, so Marcus has to set true explicitly. Since nothing is mounted and the path is not checked to exist, he makes sure the folder is present. The agent also needs the `read` tool enabled.